**`desktopSessionCleanupPeriodDays` (Claude Code setting)**

`desktopSessionCleanupPeriodDays` puts an age limit, in days, on transcripts of sessions started or last continued in Claude Desktop's Code tab. Without a limit, Claude Code keeps those transcripts at any age, except in cases such as a session deleted in Claude Desktop. The key belongs in user or managed settings and takes a whole number, minimum `0`. Its default of `0` sets no age limit. Covering sessions that the Code tab still lists requires Claude Desktop v4.16336.0 or later.

```json
{
  "desktopSessionCleanupPeriodDays": 90
}
```